Before announcing it to the support team, Andre wants proof that Claude can reach the internal billing API he has just set up, and that the calls use the right identity.

A Claude Tag custom connector is verified with a small read and a log check. In a channel where the connector applies, Andre starts a new thread, since new threads pick up the connector on their own. He asks Claude to make a small read against the API, with his own host in place of the example:

```text
@Claude can you reach api.example.com? Try a GET on /health.
```

Next he opens the billing service's own audit log and confirms that the call landed under the service account whose credential the connector holds.